A technical writer wants a script that has Claude Code fix typos in her documentation and commit the result. Nobody will be at the keyboard to approve each action, and she wants the job kept to those few actions.

Two Claude Code flags work as a pair here. `--allowedTools` pre-approves the tools the run uses, and `--permission-mode dontAsk` refuses most other calls that would have prompted for permission.

```bash
claude -p "Fix the typos in README.md and commit." \
  --allowedTools "Read,Edit,Bash(git add *),Bash(git commit *)" \
  --permission-mode dontAsk
```

With `-p`, the command runs once and exits. Reading, editing, `git add` and `git commit` are approved in advance. `dontAsk` refuses most, not all, of the other calls, so for a tighter boundary she can also run the job in a container or VM.